Nadia, a bookkeeper with a Pro subscription, has kept a single Claude conversation going all month and wonders why she seems to reach her plan's usage limit sooner than she used to. One documented cause is automatic context management. On paid Claude plans (Pro, Max, Ultra, Team, Enterprise) with code execution enabled, Claude summarizes earlier messages when a conversation approaches the context window limit, the maximum number of tokens it can hold, so that new content fits. This keeps long threads going in most cases, but it has a cost: longer conversations that trigger automatic context management use more of the user's usage limit. Nadia can keep her month-long thread, knowing that once it is long enough to trigger summarizing, it draws more heavily on her usage limit.